An adversary that can grind through tedious steps takes much of the value out of defenses that only make an attack tedious. Rate limits, non-standard ports, extra pivot hops and SMS-based MFA fall into that friction category. Controls that survive an attacker with unlimited patience include expiring tokens, credentials bound to hardware, and network paths that are absent rather than merely inconvenient. The aim is to restrict what an intruder can reach after gaining a foothold. Anthropic calls this approach "Design for breach" in "Preparing your security program for AI-accelerated offense."